Safety Cases API endpoints sit inside the Compliance API, so the Compliance API must be on before they can be used. This prerequisite is the same on all three platforms that offer the feature: the Claude API, Claude Platform on AWS, and Claude Models on Google Cloud (Anthropic managed). Each of the three offers it in beta. Through it, an organization lists, reads, and responds to the Safety Cases that Anthropic sends.